Business-pulse, a skill in Anthropic's small-business plugin, tells Claude never to block its one-page report on a single bad integration. A connector that errors or returns no data is recorded internally, and Claude moves on. QuickBooks has its own fallback: if it returns an unexpected state, such as account not connected, sync pending or an empty response, Claude marks the Cash section "n/a — QuickBooks unavailable" and proceeds, without retrying and without asking the user to reconnect.